# Initializing and Starting the Zoom Cobrowse SDK on the Customer Side

The partner-built Zoom plugin for Claude, in the anthropics/knowledge-work-plugins repository, includes a get-started guide for the Zoom Cobrowse SDK. A cobrowse session has two roles: the customer, whose website integrates the SDK, and the agent, who interacts with the customer through an embedded iframe. On the customer side, initializing the SDK and starting a session are separate calls.

Initialization uses `ZoomCobrowseSDK.init`, which takes a settings object first and a callback second. The callback receives one object with three fields: `success`, `session` and `error`. A true `success` means that the `session` object is available. Otherwise, `error` describes why initialization failed.

```javascript
const settings = {
  allowCustomerAnnotation: true,
  piiMask: { maskType: 'all_input' },
};

ZoomCobrowseSDK.init(settings, function ({ success, session, error }) {
  if (success) {
    console.log("SDK initialized successfully");
    // session object is now available
  } else {
    console.error("SDK init failed:", error);
  }
});
```

The settings shown here are the guide's minimal example. They hold two keys: `allowCustomerAnnotation: true`, which lets the customer draw, and `piiMask`, the data masking setting, with `maskType` set to `'all_input'`.

Starting the session requires a JSON Web Token (JWT). The customer page fetches that token from the developer's own token server, because JWT signing must happen server-side to protect the SDK Secret. With the token in hand, the page calls `start` on the session object that the `init` callback delivered:

```javascript
session.start({ sdkToken: token });
```

The order follows from these dependencies: `init` supplies `session`, the token server supplies `token`, and `session.start` needs both.